The NCR contract in Anthropic's claude-for-manufacturing plugin states: "Never invent a requirement." When the requirement that a part violated genuinely cannot be located, the nonconformance report (NCR) does three things. It sets the flag below, it leaves `requirement_cited` null, and it is flagged as blocking. The contract calls this a complete and honest outcome and says that an asserted requirement is not.

```yaml
requirement_not_locatable: true
```